**Authorization failures and tool failures in Claude connectors**

A connector is an MCP server that someone has connected to Claude on claude.ai or in the desktop app. It can fail at sign-in or later, during a conversation, and the two stages produce different messages and different evidence.

"Authorization with the MCP server failed" usually appears after the OAuth flow has started. One cause is specific to Microsoft Entra ID: the token request fails with `AADSTS9010010`, sometimes shown as `invalid_target`, because the `resource` value Claude sends matches none of the Application ID URIs registered on the app. In that case no token is issued. A different situation arises when the server's logs show the token being issued and the connection nonetheless fails. The developer then files a GitHub issue at https://github.com/anthropics/claude-ai-mcp/issues, giving the `ofid_` reference ID (the value found in the error URL) and the timestamps from the server's OAuth logs.

"Unexpected error while invoking tool", followed by a tool's name, belongs to the later stage. The connector shows as connected and signed in, Claude's call arrived at the server, and the server answered with an error result. Since the connection itself didn't fail, this message carries no `ofid_` reference ID.

Diagnosis of a tool failure compares the call inside and outside Claude. The developer repeats the same tool call against the server in MCP Inspector and sets its result beside the error Claude reported. The server's logs come next: they are checked for the tool handler's error at the time of the failure, and for whether every user of the connector is affected or a single account. When neither check reveals the cause, the report to Anthropic identifies the failure by tool name and time.